RileyBot, the Claude-powered learning assistant for K-12 students, is credited with five results in Anthropic's customer case study. It increases students' self-efficacy (their belief that they can succeed at a task) and confidence in learning. It reduces classroom disruption by helping students get unstuck quickly. It provides age-appropriate responses based on student learning needs. It makes AI interactions completely transparent to teachers and parents. Finally, it maintains strict safety standards for K-12 students.